Why would one organization's OAuth app be live the moment it's published, and accept a new logo with no review, when another's must wait for Anthropic? One reason is how the organization is billed. For Sign in with Claude, a beta feature set up in the Claude Console, organizations that Anthropic invoices are a special case: publishing takes effect at once and changes aren't reviewed. This case is called invoiced billing.